**Continuous measures for tradeoff criteria**

A continuous measure reports a value along a range instead of a pass or a fail. In an eval of a Claude-powered app, it is the preferred form when a criterion really expresses a tradeoff, such as "shorter is better, but not at the cost of completeness." A threshold can always be applied to the recorded values later, whereas a binary grade throws away the shape of the tradeoff.